**How to add a JWT bearer credential to a Claude Tag Bundle in Python**

This procedure uses the Python SDK with the Claude Tag API, a beta for Claude Enterprise organizations. It gives Claude access to a CRM at `crm.example.com`.

1. Save an RSA private key, unencrypted and PEM-formatted, as `private-key.pem`.
2. Collect the HTTPS token URL and the values for the `iss` and `aud` claims of the JSON Web Token (JWT). The URL can't use an IP address or include a username, query or fragment.
3. Call `create` with the Bundle ID as the first argument.

```python
from pathlib import Path
import anthropic

client = anthropic.Anthropic()

credential = client.beta.organization.claude_tag.bundles.credentials.create(
    "capp_011CZkZjLP1cWxj5EtMmdgbq",
    display_name="Customer records",
    allowed_hosts=["crm.example.com"],
    auth={
        "type": "oauth2_jwt_bearer",
        "private_key": Path("private-key.pem").read_text(),
        "token_endpoint": "https://login.example.com/oauth2/token",
        "issuer": "crm-client",
        "audience": "https://login.example.com",
    },
)

print(credential.id)
```

The call sends the four required settings and omits the optional `subject`, `scope` and `jwt_lifetime_seconds`, so each JWT stays valid for the default 300 seconds.

A credential added this way applies when Claude's request matches its hosts and also its path prefixes. The request has to go over HTTPS on port 443, and every HTTP method qualifies. Here `crm.example.com` is an exact entry that matches only that host. Writing `*.example.com` would match all hosts beneath `example.com`, however deeply nested, while leaving out `example.com` itself. Because the call has no `path_prefixes`, every path on the CRM host gets the credential.